**Reaching outside services through one standard protocol**

Suppose a team already has a service available over the Model Context Protocol (MCP) and wants an agent in Claude Managed Agents to work with it. The agent can be connected to that server and gain its tools, data sources and services through the standardized protocol. The feature that makes this connection is the MCP connector, which is in beta along with the rest of Managed Agents.